# Configuration review: retiring Opus 5.5 in Claude Desktop on 3P

The author wants to turn off Claude Opus 5.5 in Claude Desktop on third-party (3P) and start new sessions on Claude Sonnet 5. The devices run 20.24353.0, which recognizes both `defaultModel` and `deniedModels`.

```json
{
  "inferenceModels": [
    { "name": "acme-claude-opus", "behavesAs": "claude-opus-5-5" },
    { "name": "acme-claude-sonnet", "behavesAs": "claude-sonnet-5" }
  ],
  "defaultModel": "sonnet",
  "deniedModels": "Opus 5.5"
}
```

**Blocking: `deniedModels` is a string.** With a value that isn't a list, every Claude model is off until someone corrects it.

**Blocking: the entry is a display name.** Wrapping `Opus 5.5` in brackets isn't enough. Text that is neither a family name nor a Claude model ID turns off only a model with exactly that ID, so the picker's name turns off no Claude model. Use `claude-opus-5-5`.

**Remove `defaultModel`.** The app ignores it whenever `inferenceModels` is set, because the first list entry is then the default. A family name such as `sonnet` would be ignored anyway unless some model has exactly that ID.

**No extra entry is needed for the alias.** An entry that turns off a Claude model also turns off each `inferenceModels` ID whose `behavesAs` names that model, which covers `acme-claude-opus`.

```json
{
  "inferenceModels": [
    { "name": "acme-claude-opus", "behavesAs": "claude-opus-5-5" },
    { "name": "acme-claude-sonnet", "behavesAs": "claude-sonnet-5" }
  ],
  "deniedModels": ["claude-opus-5-5"]
}
```

With this version the picker omits `acme-claude-opus` although the list names it, and no chat, task, or Code session starts on it. Since the first entry is off, the next one that isn't off, `acme-claude-sonnet`, becomes the default model.